An interpolated timestamp in a system prompt header makes all content after it uncacheable in Claude API prompt caching. The value differs between requests, and the cache matches on an exact prefix, so no `cache_control` placement repairs it:

```json
"system": [
  {"type": "text", "text": "Time: <timestamp>. <long instructions>", "cache_control": {"type": "ephemeral"}}
]
```

The marker above is valid, yet the prefix it closes changes with the clock. Timestamps, UUIDs, random IDs and similar per-request values should be eliminated or moved to the very end of the prompt.